Pet owners keep asking a boarding kennel's chat whether a run is free next weekend and whether it can hold one for their dog. The assistant, built on Claude, knows only the policies written into its prompt, so it tells them to phone the desk.

Client-side tool use on the Claude API closes that gap. With it, Claude can retrieve information dynamically and take actions by asking the application to run a tool with arguments that Claude specifies. The first step is an inventory: list every external tool or API the prompt should use. The kennel's list might hold an availability lookup and a reservation call. Anthropic's example car insurance chatbot, written with the Anthropic Python SDK, begins with a list of one, a quote calculator named `get_quote`, and passes its tool definitions to `messages.create` as `tools=TOOLS`.